# Troubleshooting: a PRD draft from Claude Cowork misses the mark

**Symptom: the PRD (product requirements document) reads like a generic spec.**
Check whether the prompt names your organization's template. Put the template in the folder Cowork works from and refer to it by file name, as in "draft it in prd-template.docx". The draft then follows your team's section order and depth and reads like something your team wrote.

**Symptom: the draft is too thin, too deep or oddly structured.**
Without an example, Cowork has to guess at structure and depth. Give it a PRD you already trust and name it in the prompt, as in "match the depth of PRD-bulk-export.docx". That document becomes the quality bar the new draft is matched to.

**Symptom: rewording the prompt keeps producing similar results.**
What Cowork returns depends mostly on what it is given. A real template, a single PRD you like and honest answers to Cowork's interview questions move the draft further than any change to the prompt's phrasing. Improve those three inputs before spending more time on wording.

**Symptom: it is unclear where to start reviewing.**
Ask Cowork to mark its own uncertainty by adding this to the prompt:

```
flag anything you're not confident about
```

The flagged passages are the ones to read first when you go through the draft.